**Lower cost and faster responses for repeated content**

An application that sends Claude the same long text again and again through Amazon Bedrock can avoid having that text processed from scratch every time. Claude can keep the computation it performed on the first request and draw on it for the later ones, which lowers their cost and speeds them up. The feature that does this is prompt caching. It helps only workloads that repeat content; when every request differs, there are no savings in price or time.